Two teams at a ticketing marketplace disagree about where an Anthropic activity ID belongs in a security event. One copied Anthropic's mapping for Compliance API Security posture activities and writes the ID to `metadata.uid`. The other checks events against a newer schema release and expects it elsewhere.

Both are reading different versions of the Open Cybersecurity Schema Framework (OCSF), the open schema for security events. Anthropic's mapping uses OCSF 1.6.0. Anyone validating against another version has to check the mapped attributes against that version, because attributes change between releases:

- In OCSF 1.7.0, `metadata.uid` is the identifier of the OCSF event itself, and `metadata.original_event_uid` holds the identifier from the source.
- OCSF 1.9.0 deprecates `actor.app_name` in favor of `actor.application`.

These two are only examples. The team on the newer release should compare every attribute in the mapping with its version, rather than patch just those two.